# What a Skill Usage Row Measures

Organizations on a Claude Enterprise plan can measure skill adoption through the Get Skill Usage endpoint of the Claude API, `GET /v1/organizations/analytics/skills`, called with an API key that has the `read:analytics` scope. The response holds `data`, an array of `AnalyticsSkillActivity` objects. A row carries counters (`distinct_user_count`, `invocation_count`, `enable_count`), money fields (`attributed_list_price`, `estimated_overage_spend`, `currency`), and one object per product: `chat_metrics`, `claude_code_metrics`, `cowork_metrics` and `office_metrics`.

The usage counters share one definition of "used". A skill must be explicitly activated: the model invokes it, or the user does so through the skill's slash command, and its instructions are read into context as part of that activation. Being installed or listed as available does not count, and neither does content that arrives in context by preloading, hook injection or an ordinary file read.

Three units of use follow from that definition.

**People.** `distinct_user_count` is the number of different users on the requested day. For a date range, it is recomputed as an exact distinct count over the window rather than added up from daily values.

**Uses.** `invocation_count` is the total number of invocations, the skill counterpart of the plugin `invocation_count`. One user who invokes a skill ten times adds one user and ten uses. The field is null if the organization does not have invocation reporting enabled, and a date-range request returns the window's sum.

**Conversations and sessions.** `chat_metrics.distinct_conversation_skill_used_count` counts claude.ai conversations. `claude_code_metrics.distinct_session_skill_used_count` and `cowork_metrics.distinct_session_skill_used_count` count Claude Code and Cowork sessions. Over a date range these three are approximate, typically within 2%, and they are null on aggregated rows where no distinct count can be computed.